Right after an MCP client submits input to an asynchronous task and receives confirmation, the task's status may still look unchanged in `tasks/get` or `notifications/tasks`. That lag is allowed, because a server MAY confirm receipt of the responses ahead of updating the observable status. The confirmation itself is mandatory on success and carries an empty result. SEP-2663, the Model Context Protocol Tasks Extension proposal of 2026-04-27, calls this acknowledgement of `tasks/update` eventually consistent and types it as follows:

```typescript
type UpdateTaskResult = Result;
```

For present-day requirements, the current specification overrides this record of the accepted design.